**Section 3, Objectives and Endpoints, in FDA-Clinical-Protocol-Template.md**

`FDA-Clinical-Protocol-Template.md` is an asset of the clinical-trial-protocol skill in Anthropic's anthropics/healthcare GitHub repository. Its Section 3, Objectives and Endpoints, is laid out as a table with three columns: Objectives, Endpoints, and Justification for Endpoints. The rows group the entries into three tiers, which are Primary, Secondary and Tertiary/Exploratory. In every tier, the justification column carries the instruction "Briefly explain why the endpoint(s) were chosen."